**Worked Example: A Failing Zoom API Call and the `/debug-zoom` Skill**

A developer has a Zoom integration whose API calls have started to fail. She has installed the Zoom plugin, a partner-built Claude plugin from the GitHub repository anthropics/knowledge-work-plugins, and wants a ranked list of possible causes and a way to test them. Her case matches the plugin's `debug-zoom` skill, which is intended for failing Zoom auth, API, webhook, SDK or MCP behavior when a ranked hypothesis list plus verification steps is needed.

She describes the symptom but does not paste the error. Once the failing layer has been identified, the skill instructs Claude to request only the minimum evidence that is still missing. It names five kinds: exact error, platform, request/response, event payload and code path. For her failing call, she can supply the exact error and the request/response.

The final three steps of the five-step workflow then apply. Claude is told to propose between two and four plausible causes in order of likelihood, to point her to the most relevant deep references under the plugin's `skills/` directory, and to finish with a short verification plan that lets her confirm the fix.

The skill specifies the answer she should receive in five parts:

| Part | What it gives her |
|---|---|
| Most likely failure layer | Where the integration is probably breaking |
| Ranked hypotheses | The causes, ordered by likelihood |
| Targeted fix steps | What to change |
| Verification checklist | How to confirm the fix |
| Relevant skill links | Where to read further |